The `anthropic-workspace-id` header on Claude API responses names the workspace that a request's credential resolved to, but it is not always present. Two situations leave it out. In the first, the credential doesn't resolve to any workspace, as happens on Admin API requests. In the second, the request fails before authentication completes, and a 401 error is an example of that kind of failure.